Zoom Canvas, in its Claude marketplace listing, has eight data table tools for columns and rows, four of each kind. The column tools are:

```
canvas_data_table_create_column
canvas_data_table_list_columns
canvas_data_table_update_column
canvas_data_table_delete_column
```

The row tools are:

```
canvas_data_table_create_rows
canvas_data_table_query_rows
canvas_data_table_update_rows
canvas_data_table_delete_rows
```

Both groups include create, update and delete tools. The column group's fourth tool name uses the verb list, while the row group's uses query.